**Q: I'm testing `@modelcontextprotocol/server-filesystem` in the MCP Inspector web client. How does it find out which directories it may use, and can I set that from the UI?**

That server calls `roots/list` to learn its allowed directories, so the answer comes from the client, which in this case is the Inspector. You control it with the **Roots** setting.

Go to the Servers screen, use the control on the server's row to open Server Settings, and fill in **Roots**. The entries there are the roots that the Inspector advertises through the `roots` client capability. The filesystem server is one example of a server that reads them, and the setting is kept per server.